**Context management config in Java: regular client or beta client?**

I found the class name `BetaContextManagementConfig` while reading about context editing for Claude. Where do I import it from, and can my existing `client.messages()` call take it?

**Answer:** `BetaContextManagementConfig` is a beta-endpoint type in the Claude API Java SDK. Import it from `com.anthropic.models.beta.messages` and use it with `client.beta().messages()`, not with `client.messages()`.

```java
import com.anthropic.models.beta.messages.BetaContextManagementConfig;
import com.anthropic.models.beta.messages.MessageCreateParams;
```

The second line matters as much as the first. Your current call uses the `MessageCreateParams` from `com.anthropic.models.messages`, and the beta path needs the class of the same name from the beta package. Context editing is a beta feature in this SDK, and the config is passed through the `.contextManagement(...)` builder call.